The tool choice setting accepts these values on Claude Fable 5.2 and Claude Mythos 5.2:

```text
{type: "auto"}
{type: "none"}
```

`{type: "auto"}` is the default. The two values that force a tool call are refused with a 400 error:

```text
{type: "any"}
{type: "tool", name: "..."}
```

This restriction on forced tool calls is unchanged from Claude Fable 5.1.